**Who handles screenshot scaling in a Claude browser or desktop agent?**

*New to this. My screen is larger than what the model accepts. What does my app need to do on each turn with Claude's computer use or browser use toolset?*

Your application does the scaling in both directions.

1. Before returning a screenshot or zoom image in a `tool_result` (the block that carries a tool's output back to Claude), resize it to fit the limits of the model you're calling. The API won't do this for these toolsets, and it rejects an oversized image with a validation error.
2. When Claude returns coordinates, scale them back up to your screen's dimensions before acting on them.

The second step is needed because the coordinates refer to the smaller image you returned, so using them unchanged would target the wrong spot on the larger screen.